`"status": "running"` is the field on a `tool_result` block that makes a custom tool call async on the Messages API. The application sends the block right away, in the `user` message that follows Claude's call:

```json
{ "type": "tool_result", "tool_use_id": "toolu_01", "content": "Started job 12. The tests are still running.", "status": "running" }
```

The call stays open, and the outcome is sent later in another `tool_result` block for the same call. The field belongs to async tools, which Claude Opus 4.8 and newer models support. On an older model the request returns a 400 error.